Lena runs a language-tutoring startup whose agents work through Amazon Bedrock. Her workaround for agent memory is a folder of text files with labels like "learner likes" and "course notes," and she wonders whether the platform offers a proper labeled place for this.

Claude Managed Agents, in beta on Amazon Bedrock, has a resource for that purpose: the `memory_store`, a named container for agent memories. The documented example store is named "User Preferences" and described as "Per-user preferences and project context," which is close to what Lena tracks by hand. A store is attached to a session via `resources[]`, and its ID starts with `memstore_`. Once she has that ID, she can retrieve the store with:

```
GET /anthropic/v1/memory_stores/{memory_store_id}
```